The `/build-zoom-bot` workflow in the partner-built Zoom plugin for Claude opens with a question about the bot's role. Step one of its four steps reads: "Clarify whether the bot needs to join, observe, transcribe, summarize, or act." Claude is told to do this first, ahead of the second step, which routes the project to Zoom's Meeting SDK and RTMS as the core implementation path.